# Sign-in reference for Claude Code's `/ship`, by code host

Before the `/ship` command in Claude Code can open pull requests, you sign in to your code host once. The method differs between GitHub and the other hosts.

## GitHub and GitHub Enterprise

Sign-in goes through the GitHub CLI, version 2.63 or later. Run one of these in your shell:

```bash
gh auth login                    # GitHub
gh auth login --hostname <host>  # GitHub Enterprise
```

## gitlab.com, bitbucket.org, and Azure DevOps

**When pushing is unavailable.** `/ship` leaves the push to you if you use a Claude API key, a cloud provider such as Amazon Bedrock, a Claude apps gateway, or a HIPAA-ready organization.

**What is needed otherwise.** A saved sign-in, most often a token, is required whether the remote uses HTTPS or SSH. An existing git sign-in that the host accepts lets `/ship` commit, push, and open the pull request on the first try. A sign-in from the GitLab CLI (`glab`) can also serve to open the pull request.

**When `/ship` asks for more.** It may print steps for creating and saving a token. Carry them out in another terminal, allow Claude's review to complete, and repeat the same command. It may show a sign-in dialog instead, in which case you follow the dialog.

| Host | Detail to know |
| :- | :- |
| gitlab.com | Create a personal access token with the `api` scope |
| bitbucket.org, Azure DevOps | Claude can skip teammates' comments; you can allow them in a private repository |